**Tool reference: the vidIQ connector in the Claude marketplace**

The Claude marketplace listing for vidIQ, a connector for research and content creation on YouTube, Instagram and TikTok, names 24 tools. Each name starts with `vidiq_`. The listing presents them as one list, and this reference sorts them into four groups by the subject in each name.

Five names concern keywords, search, outliers and trends.

```
vidiq_keyword_research
vidiq_youtube_search
vidiq_outliers
vidiq_trending_videos
vidiq_trend_categories
```

The largest group holds nine names related to channels. Eight of them contain the word "channel" or "channels," and the ninth refers to subscribers.

```
vidiq_channel_stats
vidiq_channel_search
vidiq_get_channels_by_ids
vidiq_user_channels
vidiq_channel_videos
vidiq_channel_performance_trends
vidiq_channel_analytics
vidiq_subscriber_insights
vidiq_similar_channels
```

Six names relate to videos, including their transcripts, comments and thumbnails.

```
vidiq_video_stats
vidiq_get_videos_by_ids
vidiq_video_transcript
vidiq_video_comments
vidiq_similar_videos
vidiq_similar_thumbnails
```

The last four consist of two earnings tools, a balance tool and a feedback tool.

```
vidiq_video_earnings_estimate
vidiq_earnings_calculate
vidiq_balance
vidiq_submit_feedback
```

Several naming patterns repeat between the channel and video groups. Each has a stats tool, `vidiq_channel_stats` and `vidiq_video_stats`. Each has a tool whose name ends in `_by_ids`, namely `vidiq_get_channels_by_ids` and `vidiq_get_videos_by_ids`. The word "similar" appears three times, paired with channels, videos and thumbnails. The two earnings names differ in form: one includes "video" and ends in "estimate," while the other has no "video" and ends in "calculate."